A workout-planning app gave a coach's job a $20 allowance by mistake; $8 was intended. The job has used $3 so far, and the developer assumes that allowances only move upward.

They move both ways. A Claude Managed Agents (beta) session created with a budget accepts a replacement cap that is higher or lower than the current one. The field is `max_list_cost` (`maxListCost` in Java and PHP, `MaxListCost` in C# and Go), and the amount is in cents, so "500" is $5 and the intended cap is "800".

One rule limits the change: the new cap must be strictly greater than the session's consumed list cost. With $3 consumed, "800" is valid, while "300" is not accepted because it equals the amount spent. Had the job already used $8, the developer would need a cap above "800".